So that the issues that matter surface first, severity is scored against the specific environment using three factors: network reachability, vulnerability chaining, and real-world exploitability. Before that step, several investigative agents correlate data drawn autonomously from scanners, logs, asset inventories, and threat feeds, sorting true exposures from noise. After it, each validated exposure's remediation plan goes to the responsible owner, and the pipeline includes ticketing and verification. This is how the platform built by Kai, a cybersecurity startup using Claude, operates.